A real-estate listing assistant imported conversations that a partner company had generated under its own account. On Claude Opus 5, replies to those threads ignore the earlier reasoning. The developer has compared the histories carefully and found no edits.

One possible cause lies outside the history. The Claude API can leave out a `thinking` block produced by another account when that account is no longer in good standing. The request still succeeds, and the model responds without that block's reasoning.

The rule covers requests to Claude Fable and Claude Mythos models, Claude Opus 5, Claude Opus 5.5, Claude Opus 5.6, Claude Sonnet 5.5, Claude Sonnet 5.6 and Claude Haiku 5.5.

Because the omission depends on where the block came from, remedies for edited conversations, such as keeping messages append-only or freezing tool definitions, won't bring it back. Further work on the history code would not resolve this case.